A weather app's data team exposes a "batch size" setting for the job that imports events from its Claude organization. The field accepts any integer, and someone has typed 20000 for the backlog mode while leaving the scheduled mode lower.

The setting maps to the `limit` query parameter of the Compliance API Activity Feed, whose maximum is 5,000 activities per page. The cap is the same for window polling (requests bounded by `created_at.gte` and `created_at.lt`) and for cursor-driven reads, so one validation rule covers both modes: reject anything above 5,000.

The largest page is requested like this:

```bash
curl --fail-with-body -sS -G \
  "https://api.anthropic.com/v1/compliance/activities" \
  -H "x-api-key: $ANTHROPIC_COMPLIANCE_ACCESS_KEY" \
  -H "anthropic-version: 2026-10-21" \
  --data-urlencode "limit=5000"
```

A backlog larger than one page takes several requests, continuing until the response's `has_more` is `false`.